To get a Claude dashboard rebuilt in a new Perplexity thread, a user opens Share in Claude, then Export, then Send to, and sends the dashboard to Perplexity Computer. The result is a fresh thread holding the rebuilt dashboard, which stays open for continued work in Perplexity. This handoff is provided by the Claude marketplace plugin called Perplexity Computer.